A monthly budget for large language models (LLMs), offered to every employee and spendable on any AI model, grew out of one company's sales calls. Early on, its salespeople answered product questions during those calls with the Claude Slack bot, and Claude also helped train them on the product. Co-founder John Wang credited that effectiveness for the budget and said many staff prefer Claude "for its natural, empathetic interactions." The account comes from Anthropic's case study of Assembled, a support operations platform.